**Q: I run a small shop and someone told me Anthropic has a Claude plugin for people like me. What is it, exactly?**

A: That would be the Small Business plugin, whose full title is "Small Business — Your AI Business Assistant." Anthropic makes it and hosts it in the GitHub repository anthropics/knowledge-work-plugins. It is a single plugin that gives Claude 44 skills for helping to run a small business. Those skills span five areas: finance, sales, marketing, operations and hiring. The plugin also includes a router that understands plain English, so an owner can state a need in ordinary words and Claude picks the skill that fits it.